`claude-haiku-5-5`, the model ID of Claude Haiku 5.5, comes without server-side fallback on Claude Platform. If this model declines a request, the response carries `stop_reason: "refusal"`, and getting an answer from another model becomes the application's job. The app has to spot that stop reason in its own code and then send the same request to a second model, for example `claude-sonnet-5-5`. A second model can usually answer, although it may decline too.